A larger pull request, more complex surrounding code, a different review level, or more candidate issues to verify can each change what one automated review costs. Because those four factors vary from one pull request to the next, Claude Code Review in Claude Code doesn't charge a fixed amount per review. Total spend for the organization follows from that variable cost together with the count of reviews, which each repository controls through how often its reviews run.